**Q: I disabled a key in the Claude Console last week and now it won't let me switch it back on. Isn't Disable supposed to be reversible?**

A: It is, with one exception. On the API keys page (`platform.claude.com/keys/api-keys`), **Re-enable** turns a disabled key back on, but not while the **Allow creating new API keys** setting is turned off. An organization admin controls that setting for the whole organization on the Console's Security page, so ask an admin whether it's off.

Make sure, too, that you clicked **Disable** and not **Delete**, the page's other way to stop a key. A deletion is permanent. An expired key can't be turned back on either: it can only be deleted, and you create a new key to restore access.